Of 54 tests, all passing, 38 covered the frontend, against 7 for infrastructure, 6 for the backend and 3 for shared code. The author of ONBOARDING.md in Anthropic's archived Long-Horizon Coding Agent Demo took frontend to be the best-tested area and called shared and infrastructure under-tested. That author also noted that the agent, whose model the guide gives as `us.anthropic.claude-opus-4-6-v1` on Amazon Bedrock, leans toward frontend tests when left free to choose. These counts come from the latest successful run the guide records, issue #22.